A civil engineering consultant named Dana wants a small Python program that lets Claude work with her project notes. She expects pages of scaffolding before she can write the first useful function.

An MCP server, a program that offers tools to Claude, takes only a few lines to set up with version 1 of the MCP Python SDK:

```python
from mcp.server.fastmcp import FastMCP
from pydantic import Field

mcp = FastMCP("DocumentMCP", log_level="ERROR")
```

The first import brings in the server class. The second brings in `Field`, which she will use to describe tool parameters. The last line creates the server object `mcp`, and she then defines tools on it with the `@mcp.tool` decorator. The `FastMCP` import fails on version 2 of the SDK, which renamed FastMCP, so Dana installs with `uv add "mcp[cli]<2"` or `pip install "mcp[cli]<2"`.